A logistics company has grown through acquisitions. Its billing team writes PHP, the routing team writes Rust, and the warehouse app is in Kotlin. Tomasz, the architect, wants each team to make its system available to AI applications, and he worries that everyone will have to retrain in Python first.

No retraining is needed, because the Model Context Protocol (MCP) has official SDKs for ten languages: TypeScript, Python, C#, Go, Rust, Ruby, Swift, Java, PHP and Kotlin. Each one can create an MCP server, which exposes tools, resources, and prompts, and can build an MCP client, which connects to servers. All three of his teams have an official option in their own language. Tomasz should still compare them before planning, since the SDKs sit in different tiers and adopt new protocol revisions on their own schedules.